Who wrote a Skill, and who looks after it, changes nothing about how it plugs into the Claude Messages API. The request needs the code execution tool in both cases, the `container` parameter keeps one shape, and the execution environment is identical. A developer therefore learns the integration once. It covers both sources of Agent Skills (folders of instructions, scripts, and resources for Claude): the pre-built Anthropic Skills and the custom Skills that the developer uploads.